**Printing just Claude's words from a Java event stream**

Printing each chunk of a stream outputs whole event objects, which is not what a user reading the answer should see. To show only the generated text with the Anthropic Java SDK, narrow the stream of `RawMessageStreamEvent`s in two `flatMap` steps and print what is left.

```java
streamResponse.stream()
    .flatMap(event -> event.contentBlockDelta().stream())
    .flatMap(deltaEvent -> deltaEvent.delta().text().stream())
    .forEach(textDelta -> IO.print(textDelta.text()));
```

Here `streamResponse` is the `StreamResponse` returned by `client.messages().createStreaming(params)`. The narrowing is done by `event.contentBlockDelta()` followed by `deltaEvent.delta().text()`.